**Q: I'm building a coding agent on the Claude API, and the job is big enough that it'll run over several sessions. What should I think about for the handoff from one session to the next?**

Concentrate on your state artifacts, meaning whatever the agent saves about its work so a later session can pick it up. Design them for quick context recovery: when a new session begins, the agent should be able to get its bearings from them fast.

For a worked approach on Claude Platform, look at the memory tool's multisession pattern, which walks through one concrete way to do this. Anthropic's engineering article "Effective harnesses for long-running agents" (https://www.anthropic.com/engineering/effective-harnesses-for-long-running-agents) is a further reference for agents that span multiple sessions.